A team without a written playbook for data processing agreements (DPAs) can leave setup with one: once the DPA questions are done, it is offered a standalone, team-facing document of the positions just captured, suitable for circulating or giving to a new privacy hire. A team that already has a DPA template, negotiation playbook or fallback-positions memo can share it up front, and Claude is told to pull out the positions, confirm them and drop the questions they answer. Both paths come from the cold-start-interview skill in Anthropic's privacy-legal plugin.